A 24-hour turnaround replaced the two to three days that marketing review used to take at Anthropic, by the company's December 2025 account. Formal submissions reach the appropriate lawyer through triage, carrying pre-flagged issues, and Associate General Counsel Mark Pike noted that he continues to read the blog post and review the work himself. The drop followed the legal team's implementation of its Marketing Material Self-Review Tool, in which Claude checks marketers' content before they submit a ticket.